To write notes about a skill benchmark, an agent needs to know where the run results are, which skill was tested and where to save its observations. The run results come from the in-progress benchmark.json, located by `benchmark_data_path`. The tested skill is located by `skill_path`, and the destination for the notes, a JSON array of strings, is `output_path`. These three parameters are passed in the prompt of the analyzer agent in Anthropic's skill-creator plugin when it runs in benchmark mode.